A hobbyist writing a small meeting viewer for his chess club never signs users in, and he has no interest in whether Zoom's AI Companion is switched on. The compiler still insists that he handle both events. He asks whether he has to invent logic for them.

He doesn't. The Windows Meeting SDK guide in the partner-built Zoom plugin (anthropics/knowledge-work-plugins) says that a required callback whose functionality isn't needed can be an empty stub. The method has to exist, because leaving out a pure virtual method makes the class abstract, but its body can do nothing. The guide's two examples match his case:

```cpp
void AuthServiceEventListener::onLogout() {
    // We're not using user login, so this never fires
    // Empty implementation is fine
}

void MeetingServiceEventListener::onAICompanionActiveChangeNotice(bool bActive) {
    // We don't care about AI Companion status
    // Empty implementation is fine
}
```

`onLogout()` never fires when the app doesn't use user login.